Different kinds of coding tasks can call for different workflows when working with Claude Code. For UI changes, Anthropic suggests visual iteration; for algorithmic work, test-driven development; and for building features, a sequence it calls explore-plan-code-commit. These pairings are offered as options a project might write into its CLAUDE.md configuration file, in the guide "Using CLAUDE.md files: Customizing Claude Code for your codebase," published November 25, 2025.